On Monday morning, an e-commerce analyst named Devraj is asked for three things before Friday's management meeting: an answer on how things have been performing, a visual overview, and a short written brief for the director. All of the underlying numbers sit in his company's Voyado account.

Each request matches something that the Voyado Customer Engagement plugin offers, according to its listing in the Claude marketplace. The listing says that users can ask questions about their Voyado Customer Engagement data, analyze performance, and build dashboards, summaries and briefs.

Devraj can therefore add the plugin through the listing's "Add to Claude" link and take the week's tasks in order. He asks his questions about the data first, then analyzes performance. After that he builds a dashboard for the overview and a brief for the director, with a summary for colleagues who miss the meeting.